**Q: How does Assembled tell whether its AI model's answers are any good, and does that checking change anything?**

Assembled, whose support product Assembled Assist runs on Claude, measures AI model performance with its own evaluation system. Every support agent response goes through that system, which builds a "golden dataset," a reference set used for comparison. When a human agent modifies an AI-generated response, the system analyzes the changes to improve accuracy continuously. Anthropic's case study of Assembled credits this approach with helping raise accuracy for one major customer from 62% to 90% across hundreds of categories. That figure applies to the single customer, which the case study does not name.